**Why the GitHub MCP server runs in a container**

Security and isolation are the reasons the official GitHub MCP (Model Context Protocol) server runs inside a container in the Claude Cookbook example for the Python Claude Agent SDK. The server definition launches that container directly:

```python
"command": "docker",
"args": ["run", "-i", "--rm", "-e", "GITHUB_PERSONAL_ACCESS_TOKEN", "ghcr.io/github/github-mcp-server"],
```

The example therefore depends on a running Docker, set up by installing Docker Desktop and confirmed with `docker --version`. A Docker that refuses to start calls for a look at the BIOS to see whether virtualization is turned on.